Claude Tag, which lets Slack users mention @Claude to give it a task, bills its work in a group DM to the user's organization. The charge does not fall on the user's individual seat. Anthropic's Claude changelog stated this on October 2, 2026, in the entry announcing that a few people could share a task with Claude in a Slack group DM without creating a channel.